**Decision Guide: Choosing a Skill in the Glean Plugin for Claude**

The Glean plugin for Claude runs on the user's computer and ships with six skills, six agents and two hooks. The skills are catch-up, code-owners, codebase-context, find-examples, find-expert and glean_run. This guide matches a need to one of them.

**You have been away and want to know what happened.** Choose catch-up. For a defined time window, it brings together meetings, decisions, action items, mentions and important threads. "catch me up" and "what did I miss" are among its trigger phrases.

**You need to understand how an internal system is put together.** Choose codebase-context. It gathers architectural context from code and documentation across the organization, and it is the skill for learning a system's architecture, finding its repos or getting an overview.

**You are about to build something and want to see prior usage.** Choose find-examples. It searches internal repositories for examples of an API, library or code pattern in use, so that you can see how other teams handle it before you implement something new.

**You want the person who really knows a subject.** Choose find-expert. It locates subject matter experts on a topic, technology or internal system by combining code contributions, document authorship, and meeting or discussion activity as signals of expertise.

**Your question is about a specific code area and its people.** Choose code-owners.

**You have a task in an enterprise app.** Choose glean_run, which discovers and runs Glean skills for enterprise app tasks.